At least one of six features must be present before a task for above-level science students counts as a real extension. Quantification is available for grades 3+ and the societal/ethical dimension for grades 6–12. The other four are engineering application, a counter-phenomenon or anomalous case, a forward Performance Expectation (PE) preview, and scientific argumentation. The list comes from rule R7 in `references/science.md` of the `k12-lesson-differentiation` skill, in the GitHub repository anthropics/k12-teacher-skills.